**Q: I set `alwaysLoad` on my MCP server, but one of its tools is still deferred in Claude Code. Shouldn't the server setting cover every tool?**

A tool can opt out. Claude Code 2.1.285 (September 29, 2026) changed MCP tool loading so that a tool setting its own `_meta['anthropic/alwaysLoad']` to false stays deferred, even when its server is set to `alwaysLoad`. This applies to servers that come from `--mcp-config`, from the Agent SDK, or from a plugin.

Inspect that tool's `_meta` field. If `anthropic/alwaysLoad` is false there, the tool-level value wins over the server's `alwaysLoad` setting. Server authors can use this on purpose, marking the server `alwaysLoad` while keeping particular tools deferred.